**Finding out where a number or figure came from**

A researcher looking at a plot or a reported value often wants to know the steps behind it before trusting it. When Claude produced that plot or value during a Claude Science analysis, the way to find out is to ask Claude, with a question such as "How was this figure made?" Claude Science is the set of scientific research tools available in Claude, and its results should be checked before use in research, publication, or decisions.